**My colleague made a slide deck straight from Claude Code with `/slides`, but I don't even have that command. What am I missing?**

`/slides [brief]` is a skill that creates a new presentation as a Claude Slides artifact and fills it from the brief you write:

```
/slides a quarterly review of the platform team
```

It appears only when three conditions hold: you're on Claude Code v2.1.265 or later, artifacts are available in your session, and the Slides template is available on your account. Miss any one and the command isn't shown, so compare those with your colleague's setup. Claude Desktop on a third-party provider has its own separate requirements.